**Checking for 720p and maximum quality before turning on HD**

A maximum quality of 3 means 720P and 4 means 1080P in the Zoom Video SDK for Web, while 0, 1 and 2 stand for 90P, 180P and 360P. These numbers belong to the VideoQuality enum. Since the Zoom plugin for Claude calls for a capability check every time before HD is enabled, an app queries the media stream first:

```javascript
const hdSupported = stream.isSupportHDVideo();
console.log('HD (720p) supported:', hdSupported);

const maxQuality = stream.getVideoMaxQuality();
```

Support for 720p comes from `isSupportHDVideo()`, and the enum value comes from `getVideoMaxQuality()`.